A community theater's rehearsal planner reads the director's messages and fills a calendar. The developer wrote a parser for "next Tue", "7ish" and "about two hours", and it keeps growing.

Structured outputs on the Claude API let a JSON schema describe the shape of each string, either through a regex in `pattern` or through a string format. Ten formats are supported: `date`, `time`, `date-time`, `duration`, `email`, `uri`, `hostname`, `ipv4`, `ipv6` and `uuid`. Four of them cover most of this planner's fields, and the room code, which no format describes, gets a regex:

```json
{
  "day": { "type": "string", "format": "date" },
  "start": { "type": "string", "format": "time" },
  "length": { "type": "string", "format": "duration" },
  "contact": { "type": "string", "format": "email" },
  "room": { "type": "string", "pattern": "^R\\d+$" }
}
```

For Claude 5.5 and earlier models, some schema rules and limits are not the same.